Members, the Claude Console page at `platform.claude.com/settings/members`, handles workspace membership on Claude Platform. To add a person, click **Add to workspace** and make three selections: the workspace, the organization member, and the workspace role that sets their permissions there, for example Workspace User or Workspace Developer. A second click on **Add to workspace** confirms the choice.